**Starting a cloud recording throws in my Zoom Video SDK web app. How do I tell why?**

Inspect `error.type` on the caught error. The error-handling example in the Zoom plugin's Video SDK for Web recording guide wraps `recordingClient.startCloudRecording()` in try/catch and distinguishes two values. `'INVALID_OPERATION'` means that recording is not available or is already in progress. `'INSUFFICIENT_PRIVILEGES'` means that the user doesn't have permission to record. The `recordingClient` object is the one returned by `client.getRecordingClient()`.

```javascript
try {
  await recordingClient.startCloudRecording();
} catch (error) {
  if (error.type === 'INVALID_OPERATION') {
    // Recording not available or already recording
  } else if (error.type === 'INSUFFICIENT_PRIVILEGES') {
    // User doesn't have permission to record
  }
}
```